Reserved shortcuts in Claude Code are key combinations that the keybindings file at `~/.claude/keybindings.json` cannot reassign. There are seven of them. Ctrl+C is hardcoded as interrupt/cancel, and Ctrl+D is hardcoded as exit. Ctrl+M, Ctrl+[, Ctrl+I and Ctrl+H are reserved as well. The seventh, Caps Lock, is unavailable because it is not delivered to terminal applications at all. Anyone customizing Claude Code's keyboard shortcuts should choose keys outside this list for their own bindings.